List Slack Workspaces (`GET /v1/organizations/claude_tag/slack_workspaces`), a method of the Claude API's beta Claude Tag API, has four error codes of its own:

- `api_key_scope_missing`
- `claude_tag_writes_not_enabled`
- `compliance_configuration_restricted`
- `organization_level_scoped_api_key_required`

Every one of them comes with HTTP status 403. The status is therefore identical across the four, and the value of `error.details.error_code` in the response body is what distinguishes one from another.